**Comparison: Fastmail's MCP server beside IMAP, CalDAV and CardDAV**

Fastmail, whose MCP server is listed in the Claude marketplace for Fastmail customers and accounts, introduces the server by comparing it with three other interfaces. The comparison has one point of likeness and one point of difference.

*How they are alike.* Fastmail calls the MCP server another API and places it next to IMAP, CalDAV and CardDAV.

*How they differ.* The distinction is the software each one is built for, as Fastmail describes it:

| Interface | Designed for |
|---|---|
| IMAP, CalDAV, CardDAV | Mail apps or calendar clients |
| Fastmail MCP server | AI models, to use directly |

*What MCP is.* According to Fastmail's listing, MCP is a standard that governs how AI clients talk to external data and tools. The standard is open, and no single AI provider is tied to it.

*What this means with Claude.* Fastmail says that a user who points Claude at the MCP server can make requests in ordinary language. The user might ask what tomorrow's calendar holds, ask for a draft reply to an email, or ask for an address stored among their contacts. In Fastmail's words, Claude "will do them against your real Fastmail account."